Repeated prerequisite failures in parallel batches suggest that calls with ordering needs are landing in the same Claude API response. An application can handle each case afterward by returning a `tool_result` with `is_error: true`, and it can also make such batches less frequent. The second approach takes a single line added to the system prompt: "Only batch tool calls that are independent of each other."